A forty-line helper function sits in the codebase of a chess-lesson site. It walks through each Claude response, copying fields one by one into a dictionary for the site's templates, and a second function turns that dictionary into text for a message queue.

Both helpers can go. The `Message` that `client.messages.create(...)` returns in the Anthropic Python SDK is a Pydantic model (a typed Python data object), and it comes with two conversion methods. `to_dict()` returns a plain dict, and `to_json()` serializes the model to JSON.

```python
import anthropic

client = anthropic.Anthropic()
message = client.messages.create(
    model="claude-opus-5-6",
    max_tokens=1024,
    messages=[{"role": "user", "content": "Explain what a knight fork is."}],
)
for_templates = message.to_dict()
for_queue = message.to_json()
```

The site passes the dict to code that stays inside Python and sends the JSON form to the queue.